A budget examiner leaves his usage screen open on a second monitor all day. After an hour of heavy work with Claude the figures have not changed, and on Monday morning one window showed no reset time at all.

Both observations are normal for the **Usage** page in Claude for Government. The page does not refresh on its own while it is open. To pull the latest figures, he selects the refresh icon next to **Last updated**.

The text beneath each window's label tells him its state. **Resets …** means that window, either the 5-hour or the 7-day one, is running. **Starts when a message is sent** means no window is running, which explains what he saw on Monday.